Claude Code cloud sessions, which run on cloud infrastructure instead of a local machine, let a user delegate tasks that need no active supervision. The user picks a GitHub repository and describes what should be done, and Claude works on it in the cloud. After Claude Code has started on the task, the user can leave the page completely and the work keeps going.